**Q: I like to omit optional fields and trust API defaults. Any reason to treat the thinking mismatch setting differently?**

There is: `prefix_mismatch_behavior` has no single default. It controls what the Claude API does when preserved thinking's prefix check finds that the conversation before a thinking block was edited, and its default varies by model and by surface. With the field left out, the check may be recorded but not applied, so a run of successful requests tells you little. On any model with preserved thinking (Claude Mythos 5.2 or Claude Haiku 5.5, for instance), send an explicit value under the header: `"error"` to fail the request, or `"drop_block"` to lose the invalidated reasoning and continue. Don't choose `"error"` for production while a measured cause is still unfixed.